If one customer shows up twice in a ranking and the customer concentration figure looks inflated, unfiltered total rows can be the cause. A sales-by-customer summary gives each customer a parent summary row plus a separate total row, so rows marked as totals have to be removed before any ranking or concentration calculation. This warning, titled "Do not double-count inside one source," is among the instructions for Claude in the growth-pulse skill of Anthropic's Small Business plugin.